**I've run plenty of software rollouts, and my understanding is that Anthropic suggests layered reviews for an AI pilot, something like weekly, monthly and quarterly. Have I got that right?**

Yes. Anthropic's Enterprise AI Transformation Guide suggests considering a pilot review cadence, meaning a fixed schedule for examining results, with three layers. The first is regular stakeholder reviews, supported by weekly dashboards, which turn raw metrics into actionable insights. The second is monthly business reviews, which present trend analysis on whether the pilot will meet its success thresholds. The third is quarterly executive briefings, which synthesize findings into strategic recommendations. The guide phrases this as something to consider establishing, so it is a suggested structure and not a requirement.